**`behavesAs dropped: not an accepted value`**

The message `behavesAs dropped: not an accepted value` appears under `Parse errors` in `managed-config.txt`, a file in the diagnostic report of Claude Desktop on third-party (3P). It means that the value of `behavesAs`, the `inferenceModels` field that names the Claude model behind an ID, isn't a model ID. Replace it with a full ID such as `claude-sonnet-5`. A family name such as `sonnet` isn't accepted.